**Scopes for participant QoS summaries in Zoom**

To pull a QoS summary of participants through the Zoom API, the OAuth scope depends on whether the event is a meeting or a webinar, and each comes with an `:admin` or a `:master` suffix:

```
dashboard:read:list_meeting_participants_qos:admin
dashboard:read:list_meeting_participants_qos:master
dashboard:read:list_webinar_participants_qos:admin
dashboard:read:list_webinar_participants_qos:master
```

The first pair belongs to "List meeting participants QoS Summary" and the second to "List webinar participants QoS Summary". The partner-built Zoom plugin in anthropics/knowledge-work-plugins files both under QSS Dashboards in `granular-scopes.md`.